**Tool arguments from Claude land in one lump at the end even though streaming is on. Is there a setting on the request that I missed?**

The setting lives on the tool. By default the Claude API buffers each tool-input parameter, so the `input_json_delta` events (the fragments of the arguments) arrive in one burst at the end. Eager input streaming changes that, and you enable it per tool with `eager_input_streaming: true`. Where it goes with the beta `betaZodTool` helper depends on your `@anthropic-ai/sdk` release:

```typescript
const definition = {
  name: "get_weather",
  description: "Get current weather for a location",
  inputSchema: z.object({ location: z.string() }),
  run: async ({ location }: { location: string }) => `72°F and sunny in ${location}`,
};

// 0.136.0 and later: an option
const getWeather = betaZodTool({ ...definition, eager_input_streaming: true });

// before 0.136.0: spread onto the returned tool
const getWeatherOld = { ...betaZodTool(definition), eager_input_streaming: true };
```

With it on, wrap the runner's loops in `try`/`catch`, because unparseable input JSON rejects the iteration.